**Block types allowed in browser member results**

A member result is the `tool_result` your application returns for a call to one tool in the Claude API's browser use toolset (`browser_toolset_20260801`). Its content accepts three block types only: `text`, `image`, and `browser_state`, which reports open tabs and state changes. Any other type causes an `invalid_request_error`. This `content` array combines two of the permitted types:

```json
[
  { "type": "text", "text": "Clicked element ref_5." },
  {
    "type": "browser_state",
    "tabs": [
      { "tab_id": "tab-1", "title": "Documentation", "url": "https://example.com/docs", "active": true }
    ]
  }
]
```